# Permission handling in the TypeScript Claude Agent SDK, 0.3.292 to 0.3.302

A host application built on the TypeScript Claude Agent SDK shapes tool approval in several places, and five of them changed across these releases.

**Starting mode.** The `permissionMode` option picks the mode a session opens in. Version 0.3.302 changed what happens when it is left out: on third-party providers, with telemetry off, or on a fresh install, the session starts in `default` mode, the mode with manual approvals. A host that wants auto mode under those conditions passes `permissionMode: 'auto'`.

**Policies on single tools.** Version 0.3.301 let sdk-type MCP (Model Context Protocol) server configs carry `tools` entries with a `permission_policy` of `always_ask` or `always_deny`. The policies are applied on `initialize` and on `setMcpServers()`.

**Inputs rewritten by hooks.** PreToolUse and PermissionRequest hook callbacks can return `updatedInput`. In 0.3.300 that value began to be validated like Claude's own input, and unknown keys were dropped. The `canUseTool` callback was not affected.

**Size of a permission answer.** Version 0.3.295 made an answer count as a denial when its `updatedPermissions` holds over 4,096 updates, rules and directories. Version 0.3.296 brought answers that arrive after a restart under the same parsing as live ones: more than 4,096 entries is a denial, and a malformed list is ignored as a whole.

**The "always allow" hint.** In 0.3.292, `canUseTool` options started carrying `suppressAlwaysAllowRule: true` for connector tools that an organization had set to require approval, so that hosts could hide their "always allow" choice. Version 0.3.300 reverted this, so a host on 0.3.300 cannot count on the flag for those tools.